When the `claude` command is started from inside a Claude app session, Claude Code can report that the app's sign-in is not usable by such programs. The remedy is a terminal login, and it belongs on the same machine that ran `claude`:

```bash
claude auth login
```

The error text that calls for this step reads `Programs started in a Claude app session can't use the app's sign-in`.